An executive director reviewing her draft AI rules counts twenty prohibitions and worries staff will give up before reading them. Claude Academy's nonprofit tutorial advises keeping the banned list short, since a long one reads as a warning and staff stop asking about higher-stakes work. Its example policy has a "not permitted" list of four hard lines, which bind everyone and have no exception process:

- Entering client health or disability records, unless the organization has the HIPAA-ready version of Claude (Enterprise plans only).
- Treating Claude's output as the final decision on a client's eligibility, benefits or services.
- Anything that impersonates a real person.
- Doing work covered by the policy in a personal Claude account or any other AI tool.

She can move her legitimate but higher-stakes items into the ask-first tier, where the policy owner agrees on guardrails case by case.